"Dynamic workflow size" is a setting in Claude Code's `/config`, added in version 2.1.202, that controls how large Claude generally makes dynamic workflows, with small, medium or large agent counts. It is an advisory guideline, not an enforced cap. Version 2.1.202 also added the OpenTelemetry attributes `workflow.run_id` and `workflow.name` to telemetry emitted by workflow-spawned agents, so a workflow run's activity can be reconstructed from OTel data.